A lawyer decides whether to accept lower-confidence sources, according to Anthropic's claude-for-legal litigation-legal plugin. So when Westlaw, CourtListener, Trellis, Descrybe or a firm platform yields few or no results on a forum's deposition rules or an impeachment cite, Claude is instructed to report the findings and stop instead of drawing on web search or model knowledge unasked. The choices presented are a broader query, a different research tool, a web search tagged `[web search — verify]` to be checked against a primary source, or keeping the `[UNCERTAIN]` marker and stopping. The `deposition-prep` skill names this rule "No silent supplement."